A wrong PIN source or a wrong session order is the suspected cause when a Zoom Cobrowse agent cannot find the PIN. When the symptom is instead an invalid token, the things to inspect are the signing secret and the claim names in the JWT (JSON Web Token). Both pairings are branches of the Fast Decision Tree in the Zoom plugin's Cobrowse 5-Minute Preflight Runbook.